Rosa, a product manager, has a nightly job in which Claude writes up recent commits and open issues for her team's repository. She wants to open the run's page in GitHub and read the write-up right there.

In the Claude Code GitHub Action, adding `display_report: "true"` under `with:` shows Claude's report in the run's summary:

```yaml
- uses: anthropics/claude-code-action@v1
  with:
    anthropic_api_key: ${{ secrets.ANTHROPIC_API_KEY }}
    prompt: "Generate a summary of yesterday's commits and open issues in ${{ github.repository }}"
    display_report: "true"
    claude_args: |
      --allowedTools "mcp__github__list_commits,mcp__github__list_issues"
```

Two cautions apply before she adds the line. She should turn it on only if she trusts everyone who writes the commits and issues that Claude reads. The report is also visible to anyone who can view the run, not just to her.